**Who picks the skill in MCP: model or user?**

Either one can, and the host application decides. The Model Context Protocol (MCP) Skills extension (`io.modelcontextprotocol/skills`), which lets servers offer skills made of a `SKILL.md` file and optional supporting files, does not mandate a specific user interaction model.

Host applications determine how skills are exposed to the model and to the user. A skill can be selected by the model, based on its name and description, or it can be selected explicitly by the user. If you build a host, that design is yours to choose. If you build a server, don't assume one selection style, since the extension leaves it to each host.